**Q:** I had Bash sandboxing on in Claude Code and typed a shell command myself after `!` at the prompt. It seemed to ignore the sandbox limits. Is that a bug, and are there other cases like it?

**A:** That's expected. Commands you type after `!` at the Claude Code prompt can run unsandboxed, meaning without the operating system limits on file writes and network hosts that Bash sandboxing applies. Other shell commands can run unsandboxed too, for example:

* Commands you exclude from the sandbox
* Commands Claude retries outside the sandbox
* Commands Claude runs when sandboxing fails to start

Your permission mode still decides when Claude asks to run a command unsandboxed, such as after a failure, although some unsandboxed commands can skip approval.